A freelance web designer lets Claude run shell commands in his client projects. He wants a chance to stop the destructive ones, but he does not want to approve every directory listing along the way.

The Blast Radius mod for Claude Code, from the `anthropics/claude-code-playground` repository, draws that line. When Claude calls Bash with a command the mod treats as risky, such as `rm -rf`, `git reset --hard`, a force push or a migration, Blast Radius stops the call and works out what the command would touch. It then opens a pane with two buttons. **Proceed** runs the command, and **Cancel** refuses it. After a refusal, Claude sees both the refusal and the reason.

Commands outside the mod's list run as normal. The mod reads command text without fully parsing shell, so forms such as `xargs rm` or `bash -c "..."` aren't caught.